nCino Mortgage Admin MCP is built on the open Model Context Protocol, according to its listing in the Claude marketplace, and the letters MCP in the plugin's name stand for that protocol. The listing adds that the plugin connects with no custom integration code. Its purpose is to let administrators manage nCino Mortgage users and org structure directly from Claude.